Yesterday Felix, a sales operations specialist, shared a Claude conversation about pricing ideas with his manager without trouble. Today he can't share one in which Claude ran code on pipeline data and created a forecast file, so he is pasting screenshots into an email.

The difference is what Claude did in the conversation. In the unified Claude experience on Claude Enterprise, which merges Chat and Cowork, conversations where Claude did agentic work, like running code or creating files, can be shared only when two settings are both on: Share chats and Share cloud sessions. With only Share chats on, the forecast conversation can't be shared. Felix should ask his admin to check Share cloud sessions. Sharing is among the settings admins should check before a pilot.